Kofi is building a tiny puzzle board for the terminal in a Claude Code mod and tries handing nested arrays straight to `Raster`, the element for grids of colored character cells. Its `cells` prop expects a packed string, alongside `key`, `columns` and `rows`. A helper in his own module, not a built-in, does the packing from `[character, color]` pairs:

```javascript
const DEFAULT_COLOR = 0x01000000
function cellsOf(rows) {
  const numbers = rows.flat().flatMap(([char, color]) => [char.codePointAt(0), color, DEFAULT_COLOR])
  return new Uint8Array(Uint32Array.from(numbers).buffer).toBase64()
}

Raster({
  key: 'grid',
  columns: 3,
  rows: 2,
  cells: cellsOf([
    [['█', 0x2e7d32], ['█', 0xf9a825], ['█', 0xc62828]],
    [['█', 0x2e7d32], ['█', 0x2e7d32], ['█', 0xf9a825]],
  ]),
})
```

The result is two rows of three blocks: green, amber and red on top, then green, green and amber. Each color is rounded to a smaller palette when it is drawn.